**The search result block in the Claude API**

A search result block carries one retrieved document to Claude. Its `type` is `"search_result"`, `source` says where the document comes from (such as an article's web address), `title` names it, `content` is a list of text blocks holding its text, and `citations` turns citations on. A help center article looks like this in Python:

```python
{
    "type": "search_result",
    "source": "help.example.com/returns",
    "title": "How to return an item",
    "content": [
        {"type": "text", "text": "Start a return from the Orders page. Returns are free."}
    ],
    "citations": {"enabled": True},
}
```

The app sends one such block for each document it retrieved.